The latency optimization guide in the claude-api skill is the one that `/claude-api latency-optimize` leads to. Its subject is cutting the time per completed task in work built on the Claude API. A run of the guide aims at one of two outcomes: a shorter wait that the user can trust, or a straight answer to the question the user asked. Producing a document about latency is not the goal, and the guide is acted on rather than summarized back to the user.